**`PostToolUse` hooks and exit code 2 in Claude Code**

A `PostToolUse` hook in Claude Code is a script that runs after a tool action, such as a file edit matched by `Edit|Write`. Because the edit has already happened, the hook cannot undo it. The script reports the problem instead: it writes a message to stderr and exits with code 2. That exit code puts the message in front of Claude, and Claude can then fix the offending line.

```bash
echo "secure-api-review rule 4: a pii field reaches a log or an error message." >&2
exit 2
```